**Four bytes pick the key, the rest is the signature**

After base64 decoding, the last token on a checkpoint's signature line holds two things joined together. The opening 4 bytes identify which public key to use, and everything after them is the signature proper. What was signed is the checkpoint text up to the blank line, counting the newline that ends the body's last line; this is the note body. In the beta Access Transparency transparency log of the Compliance API, the 4-byte selector corresponds to the `key_hash` field of an entry in `log_keys`.